**My Mac showed Claude Code's "Transcript writes are failing" warning immediately after a permissions problem, but my teammate on Windows says theirs took a while to appear. Is one of us misconfigured?**

The difference is expected, because the timing depends on the error. Claude Code shows the warning on the first failed write for conditions that don't clear on their own: a full disk, an exceeded disk quota, a read-only filesystem, a path over the filesystem's length limit, or a permission error on macOS and Linux.

For most other errors, including permission errors on Windows, it waits for repeated failures spanning at least a minute. On either platform, the fix for a permission error is restoring write access to the transcript location.